**My `org:admin` token handles everything except the Activity Feed**

*Console org here. Members, service accounts and federation rules all work with the token in `ANTHROPIC_AUTH_TOKEN`. What did I misconfigure for the feed?*

Probably nothing. An `org:admin` OAuth token covers nearly all Admin API endpoints of a Claude Console organization, including the OAuth-only ones such as service accounts, but the Compliance API's Activity Feed is outside its reach. The feed takes an Admin API key (`sk-ant-admin...`), created in the Claude Console by an organization admin.

The default Anthropic SDK client and the `ant` CLI read the token automatically from `ANTHROPIC_AUTH_TOKEN` and send it as `authorization: Bearer`. They read the key from `ANTHROPIC_API_KEY`. When both variables are set, the API key is used, so leave `ANTHROPIC_API_KEY` unset in the shell where the token should apply.